**Why the tool runner stopped in the middle of a Managed Agents turn**

If a developer's event-loop function returns as soon as a stream drops, the session tool runner is cancelled with it, even though the Claude Managed Agents turn is unfinished. That function, which also sends the `user.message`, must therefore keep reconnecting until the turn ends. The dependency comes from how the two run side by side in Python:

```python
client = AsyncAnthropic()
runner = client.beta.sessions.events.tool_runner(session.id, tools=[run_tests], max_idle=None)
async with asyncio.TaskGroup() as group:
    running = group.create_task(runner.until_done())
    await follow_session(client)  # developer-written event loop
    running.cancel()
```

The construct holding both is `asyncio.TaskGroup`, which requires Python 3.11+.